The OpenTelemetry settings page in the Claude Console, at https://platform.claude.com/settings/opentelemetry, is where an organization admin adds a destination for Claude API spans. Open the page and click **Add destination**. Configure the destination's fields; **Name** is optional and can be something like "Acme's observability platform." Then click **Add destination** to save it.